While drafting the customer table for a knitting-pattern shop, a developer adds a column for "Claude password" and then stops. Shoppers will log in with their Claude accounts, but what will the shop actually have to store?

The column can go. With signing in with Claude, a beta feature of Claude Platform, the app never receives a user's Claude credentials. What arrives is a signed ID token that holds the details the shopper approved on Claude's approval page. One detail is an identifier for the shopper's account. The email address and name are included only if the app requested them. If the shop wants to greet people by name and email their order receipts, its sign-in request must ask for both, and the shopper sees that request before approving.